**Q: Will I have to explain our timezones and shift rules all over again every time I start a root cause investigation with Claude for Manufacturing?**

You shouldn't have to. The `root-cause-capa` skill tells Claude to read timing facts from the `## Plant context` block, which the plugin's `onboarding` skill already established, rather than asking again.

Three things are read from it. The first is the timezone of each data source and whether its timestamps are zone-aware or naive (carrying no timezone). The second is the production-day boundary together with the cross-midnight attribution rule. The third is the observed clock skew from the offset self-check, in which `onboarding` compares a single event recorded in two systems and reports the measured difference.